**Q: My Claude plugin's agents and hooks do nothing in chat. No error either. Broken?**

Silence is the expected behavior there. A plugin's agents and hooks load in Cowork and in Claude Code. Chat ignores them and raises no error, so the lack of a message doesn't point to a fault in your files.

One exception applies: a conversation with the unified Claude experience, which combines chat and Cowork, doesn't ignore them the way plain chat does.

To confirm that your agents load, start a Cowork task with the plugin installed. If ordinary chat users matter to you, put the essential behavior in skills or commands, since those load in chat, Cowork, and Claude Code.